Allow-list and deny-list scoping are the two ways to trim `agent_toolset_20260401` for a single agent in Claude Managed Agents (beta). In the first, `default_config` disables everything and `configs` enables named tools; `read`, `glob` and `grep` alone make a read-only reviewer. In the second, `default_config` enables everything and `configs` disables named tools; dropping the web tools leaves a test writer that edits and runs code. In the Python SDK:

```python
# allow-list
{"type": "agent_toolset_20260401",
 "default_config": {"enabled": False, "permission_policy": {"type": "auto"}},
 "configs": [{"name": n, "enabled": True} for n in ("read", "glob", "grep")]}
# deny-list
{"type": "agent_toolset_20260401",
 "default_config": {"enabled": True, "permission_policy": {"type": "auto"}},
 "configs": [{"name": n, "enabled": False} for n in ("web_fetch", "web_search")]}
```